Anthropic's Founder's Playbook pairs two tools for security work in the Launch stage, the post-MVP phase of a startup. Claude Code first scans the codebase against the compliance frameworks the target market requires. The founder then feeds those findings to Claude, which the playbook recommends for help with prioritizing the remediation work and with designing the controls, audit logging, and access management that enterprise buyers will ask for before they sign.